**`requested_not_driving` and `variant_count_confirmed`**

Two fields in the claude-for-manufacturing plugin's variant manifest contract trigger caveats from the `trade-study-report` skill. `requested_not_driving`, inside `parametric_check`, lists parameters that the engineer wanted to vary but that are not driving dimensions in the model. When it is non-empty, the skill states that part of the requested design space was not explored. `variant_count_confirmed` records whether the engineer approved the count before generation, and when it is false the skill notes that the variant set was not confirmed with the engineer.

```yaml
parametric_check:
  ran: true
  driving_parameters: ["wall_thickness", "rib_count", "fillet_radius"]
  requested_not_driving: ["hole_pattern"]
  external_references_present: false
variant_count_confirmed: true
```